A freelance bookkeeper is asked by a client where the numbers in an AI cash forecast would come from. The worked example for the cash-flow-snapshot skill, part of Anthropic's Small Business plugin, shows the inputs being pulled from two connectors.

QuickBooks supplies accounts receivable aging, meaning the unpaid customer invoices with their amounts, due dates and days outstanding. It also supplies fixed costs, taken from recurring accounts payable: in the sample data, payroll of USD 22,000, rent of USD 3,200 and software subscriptions of USD 480.

PayPal settlements supply each customer's historical payment lag, recorded as a mean lag, a standard deviation and a number of payments on record. The sample customer BlueSky LLC, for instance, has a 7-day mean lag, a 2-day standard deviation and 8 payments.